**Q: You can't charge money for copies of GPLv3 code, right? It's free software.**

You can. Section 4 of GPLv3 lets you charge any price or no price for each copy you convey, and you may offer support or warranty protection for a fee.

Section 4 covers verbatim copies of the program's source code, which you may pass on in any medium if you meet its conditions. Each copy must conspicuously and appropriately carry an appropriate copyright notice. Notices saying that the license and any non-permissive terms added under section 7 apply must stay intact, as must all notices of the absence of warranty. Every recipient must get a copy of the license along with the program. THIRD_PARTY_NOTICES.md in the anthropics/skills repository reproduces GPLv3 as the license for FFmpeg 7.0.2.